**What reaches Anthropic when Claude Code runs on Bedrock or Vertex**

Organizations using Claude Code with Bedrock or Vertex API keys can cut the data sent to Anthropic down to essential telemetry. Every model API request goes straight to their Bedrock or Vertex endpoints. The essential-telemetry-only behavior depends on two conditions holding together: Claude Code must be configured for Bedrock or Vertex, and `CLAUDE_CODE_DISABLE_NONESSENTIAL_TRAFFIC` must be set.